**A reviewer needs to list, fetch, and decrypt files**

A reviewer on your team who reads Transcripts and Safety Cases from your Enterprise Frontier Safeguards (EFS, in beta) S3 bucket gets access through their own IAM policy, with no change to anything the setup file created. Five prefixes are in scope, and S3 access to any other shouldn't be granted: `transcripts/`, `review-cases/`, `review-responses/`, `review-summaries/`, and `review-notices/`. Listing takes `s3:ListBucket` on the bucket, restricted to those prefixes by an `s3:prefix` condition. Fetching takes `s3:GetObject` under them, and decrypting takes `kms:Decrypt` on the key.